A developer starting a Zoom integration has to pick a Zoom surface, shape the implementation, debug what fails, and find the relevant Zoom references. Helping with those four jobs, across planning, building, and debugging, is the stated purpose of a partner-built Claude plugin called the Zoom Plugin. Anthropic's GitHub repository knowledge-work-plugins holds it under `partner-built/zoom-plugin`.